**Can I just hit "run all" on the Claude RAG notebook, or will I regret it?**

*I'm watching my token spend and I have no idea how heavy the tests are.*

Think about the evaluation cells first. In the Claude Cookbook guide on Retrieval Augmented Generation (RAG), published July 2, 2024, the evaluations are meant to mirror a production evaluation system, and they can take a while to finish. Running them in full may also bring you up against rate limits, depending on your usage tier. Since you're trying to conserve tokens, follow the guide's own suggestion and consider skipping the full end-to-end eval.